**The create request succeeded, yet every follow-up is a 404**

A photo-archive assistant tags large albums with async tools on a Claude API message thread (beta `message-threads-2026-08-12`). Threshold compaction (beta `compact-2026-01-12`) produced a summary during a tagging job, so the developer built the create request with the old messages left in front of the `compaction` block. A normal reply came back; each continue request then returned a 404 error.

When the block has a summary, the API serves such a request but doesn't store it as a thread, and nothing in the response reveals that. Pasting the call's turns after the block fails differently: a thread started from the block keeps no record of running calls, so it can't accept the later results.

The working route omits `thread`, keeps the `compact_20260112` edit, and sends the earlier messages followed by the block, until a later block has a summary and no running call.